An administrator at an animation studio switched off a single Claude Enterprise feature, code execution. The next morning, the studio's configuration diff showed the network access value for executed code as `false` too, and the developer suspected a second, unannounced edit.

A second edit isn't needed to explain it. The diff reads the Compliance API's effective organization settings endpoint, `GET /v1/compliance/organizations/{org_uuid}/settings`, whose rows show the enforced state instead of the last-stored configuration. The row `code_execution_network_egress_enabled` is `false` whenever code execution is off.

Provisioning has a similar dependency. `sso_provisioning_mode` reports a configured SCIM (System for Cross-domain Identity Management) mode only while directory sync is enabled. The diff tool can annotate both rows as dependent, so that readers check code execution or directory sync first. The Activity Feed, where changes to most of these settings surface as events, shows who changed what.